**Code review: a Python tool runner call**

The change below uses the beta tool runner in Anthropic's Python SDK with Claude Opus 5.6. The tool runner executes tools when Claude calls them and manages the conversation. `calculate_sum` is a tool defined elsewhere with the `@beta_tool` decorator.

```python
client = anthropic.Anthropic()
runner = client.beta.messages.tool_runner(
    model="claude-opus-5-6",
    max_tokens=1024,
    tools=[calculate_sum],
    messages=[{"role": "user", "content": "What is 15 + 27?"}],
)
print(runner.until_done())
```

**Comment 1: beta status.** The pull request description suggests changing models to avoid a beta dependency. That will not help, because the tool runner is beta on all models, `claude-opus-5-6` included.

**Comment 2: the tool definition still needs care.** The runner executes the tool, but defining it remains our work. That means a specified schema, an effective description and control over when Claude calls it. With `@beta_tool`, tools are defined with type hints and docstrings, so please include the function in the review.

**Comment 3: schema compliance.** The ticket requires Claude's tool inputs to match the tool's JSON Schema. Strict tool use is the feature that enforces that compliance, so look at it for this requirement.

**Comment 4: the planned approval step.** Human-in-the-loop approval calls for the manual loop instead of the runner. At that point we handle tool calls directly by parsing `tool_use` blocks, formatting `tool_result` responses and handling errors with `is_error`.

**Comment 5: more tools.** Before adding further tools, decide whether parallel tool calls suit this workflow. Parallel tool use can be turned on or off.